The Campaign Monitor plugin for Claude, which connects Claude to the Campaign Monitor marketing platform, reports on any campaign that has been sent. It returns opens, clicks, bounces and unsubscribes, together with the content that went out and a screenshot of it. A typical request for this kind of report is "Summarise my last four campaigns and tell me what's working."